**What are my options for capping how long a Claude API agent task runs?**

There are six, arranged by what they count. Each is either a stop, enforced from outside the model by your code or the API, or a signal, a count the model sees and paces itself to.

- **Tokens:** `max_tokens` is a stop enforced by the API, and a task budget is a signal.
- **Calls:** a turn cap is a stop enforced by your code, and a last-call message is a signal.
- **Seconds:** a timeout is a stop enforced by your code, and a clock shown to the model is a signal.

Every unit has one of each kind, and the two work best when used together.